# Briefing: Startup Sequencing in the Zoom Plugin's Contact Center Web Examples

**Subject.** The Zoom plugin for Claude (partner-built, in anthropics/knowledge-work-plugins) shows two startup patterns for Zoom Contact Center on the web. One uses the `zoomSdk` object and the other uses the Campaign SDK, exposed as `window.zoomCampaignSdk`.

**Pattern one: configure, then load.** The app first awaits `zoomSdk.config`, passing `version: "0.16.0"` and a `capabilities` array. Three of the five capabilities are getters: `getRunningContext`, `getEngagementContext` and `getEngagementStatus`. The remaining two are events: `onEngagementContextChange` and `onEngagementStatusChange`.

Initial data comes from `hydrate()`, an async function invoked at startup. It issues two of the declared getter calls together instead of one after the other:

```javascript
async function hydrate() {
  const [ctx, status] = await Promise.all([
    zoomSdk.callZoomApi("getEngagementContext"),
    zoomSdk.callZoomApi("getEngagementStatus"),
  ]);
  currentEngagementId = ctx?.engagementContext?.engagementId || "";
  if (currentEngagementId) ensureState(currentEngagementId);
  render(currentEngagementId, status?.engagementStatus?.state);
}

hydrate();
```

Once both calls resolve, the function records the active engagement's ID in `currentEngagementId`. When that ID is not empty, it calls `ensureState`, the example's helper that makes sure a state entry exists for the engagement. It finishes by rendering with the engagement's status. The declared `getRunningContext` capability is not called in the example's code.

**Pattern two: wait for a ready event.** The "Campaign SDK Ready Gate" defers its work until the `zoomCampaignSdk:ready` event fires on `window`:

```javascript
window.addEventListener("zoomCampaignSdk:ready", () => {
  if (!window.zoomCampaignSdk) return;
  window.zoomCampaignSdk.show();
});
```

If the SDK object is absent when the handler runs, the handler exits without doing anything. With the object present, it calls `window.zoomCampaignSdk.show()`.